**Server-side fallback in a stream: the first model's text**

Server-side fallback lets the Claude API move a refused request to another model (the feature is in beta), and in a stream the first model may already have written text when that happens. Such text is counted twice. It is part of the first model's output tokens, and it is counted again among the fallback model's input tokens. Both figures can be read in `usage.iterations`, where each attempt has an entry with its own `input_tokens` and `output_tokens`.